To find published protocols for trials similar to a new drug or device study, Claude does not run a general web search when it follows the clinical-trial-protocol skill from Anthropic's anthropics/healthcare repository on GitHub. It takes the NCT IDs of relevant trials, retrieves their protocol documents one ID at a time, and pulls protocol PDFs where the MCP interface offers them. The tool for this is `get_trial_details`, and the skill's research instructions state the limit directly: "Use ONLY ClinicalTrials.gov MCP Server".